Moving a whole Claude Enterprise organization to unified Claude (chat and Claude Cowork together) at once leaves admins with identical data and identical controls, to be read and adjusted along the way. Some admins want evidence earlier: a before-and-after spend comparison for the same people, the work those people begin delegating, how well current spend limits fit, and the effect of a changed limit or model setting ahead of a full rollout. Those results come from running a pilot with a small set of members.